**Q: My contractors are in an Okta group, so Okta passes that membership to the Claude apps gateway automatically, doesn't it?**

It doesn't. Okta emits groups only when two conditions hold: the `groups` scope is requested, and the groups claim filter on the Okta app allows those groups. If a managed policy in your `gateway.yaml` matches on groups, such as `match: { groups: [contractors] }`, request the scope in the `oidc` section:

```yaml
oidc:
  scopes: [openid, profile, email, offline_access, groups]
```

The scope covers the gateway's side only, so review the claim filter in the Okta app as well. When the issuer is the Okta org server, the Claude apps gateway also requires `userinfo_fallback: true`, because that server's id_tokens can omit email and groups.